**The `skill-creator` Skill**

`skill-creator` is a Skill that automates, end-to-end, the loop for optimizing an Agent Skill's `description`. It splits the eval set of labeled test queries, evaluates trigger rates (the fraction of runs in which the skill was invoked) in parallel, proposes description improvements using Claude, and generates a live HTML report that can be watched while it runs. It is available at https://github.com/anthropics/skills/tree/main/skills/skill-creator.